**Where are the Discord channel and GitHub repo for the MCP Agents Interest Group? I searched for names ending in "ig" and I'm not sure I have the right ones.**

Look for the `wg` suffix instead. The Agents Interest Group of the Model Context Protocol (MCP) uses the Discord channel `#agents-wg`, and its group repository is `modelcontextprotocol/agents-wg`, at https://github.com/modelcontextprotocol/agents-wg. The group was first chartered as the Agents WG on 2026-08-04 and was converted to an Interest Group on 2026-10-16. Its meetings are published separately at meet.modelcontextprotocol.io.